**Design Note: Accountability in the MCP Release Process**

This note covers how SEP-3398, a Model Context Protocol (MCP) Process proposal accepted on 2026-10-14, assigns decisions and responsibility.

**Voting**
Core Maintainer votes stay open for seven days and pass only with a majority of the eligible group.

- *Purpose of the period:* maintainers across time zones can take part, and anyone absent from the meeting has a defined chance to vote.
- *Purpose of the threshold:* a thinly attended meeting cannot accept a proposal.
- *Cost:* enough participation must be gathered before each deadline.

**Changes to frozen scope**
A fixed calendar must still admit critical security corrections during a freeze. The emergency process permits them after a full Core Maintainer vote, implementation review and relevant validation, which keeps frozen scope accountable to the whole group. For an emergency vote, the primary release manager may shorten the seven days after notifying all eligible Core Maintainers of the deadline and reason, but more than half of them must still vote in favor. Coordinated disclosure is preserved, so details of an embargoed vulnerability must stay out of public queue entries and release notes until disclosure permits. The proposal itself adds no protocol attack surface, authentication behavior or user-data handling.

**Release managers**
Each cycle has a primary and a secondary manager. The secondary role is preparation for leading the following cycle, and naming who is responsible for each overlapping cycle avoids an ambiguous handoff.

**Transition**
SEP-3398 proposed late March 2027 as the new target for the upcoming release. The later date leaves room to bring in the calendar and readiness milestones, and planning already completed still counts.